**Q: I already look at my bank balance most days, so I'm wondering what connecting Belvo to Claude would add. Is the idea that it helps me spot things and weigh choices using my actual figures?**

Yes, that matches how Belvo describes it. Belvo's listing in the Claude marketplace names three benefits of the Belvo MCP connector. The first is a clearer picture of where you stand financially. The second is understanding patterns you might not notice on your own. The third is thinking through decisions with answers based on your real numbers. These are Belvo's own claims. They rest on the connector letting Claude use your financial information when you ask about your money.